A math tutoring app on Claude Opus 4.5 gives the model a fixed number of tokens to reason with before it explains a solution. After the developer points it at `claude-opus-5-6`, the logs fill with 400 errors:

```text
"thinking.type.enabled" is not supported for this model. Use "thinking.type.adaptive" and "output_config.effort" to control thinking behavior.
```

That fixed allowance is a thinking budget, sent to the Messages API as `thinking: {"type": "enabled", "budget_tokens": N}`. Claude Opus 5.6 rejects it, so code carried over from Claude Opus 4.6, Claude Opus 4.5 or Claude Opus 4.1 hits this error if it sets a budget.

The error names the repair. The developer changes the thinking type to `"adaptive"`, removes `budget_tokens`, and picks an effort level in `output_config.effort`, which controls how much Claude Opus 5.6 thinks. `medium` is the level to start with.